**Will our projects, SSO and Compliance API keys survive the move to the new seat?**

Conversations, projects and memories remain in place when a company's Standard and Premium seats become Claude Enterprise seats. So do Compliance API keys and access, SSO (single sign-on) with domain verification, admin roles and permissions, feature and capability toggles, and every user account and session. The company keeps its existing organization ID and UUID and does not receive a fresh org from the Claude Enterprise seat migration.